**Annotated Session: From an Empty Folder to a Reply in Python**

An analyst sets up a laptop to call Claude Models on Google Cloud (Google managed) with the Anthropic Python SDK. The gcloud CLI is already installed, which local development requires. Two commands come first:

```bash
pip install -U "anthropic[vertex]"
gcloud auth application-default login
```

The `[vertex]` part of the package name matters, because `anthropic[vertex]` is the install that provides the `AnthropicVertex` client. The second command sets up Application Default Credentials, which are what the SDK client uses to authenticate. Running it might be necessary, though not in every case.

Next, the analyst saves this script:

```python
from anthropic import AnthropicVertex

project_id = "MY_PROJECT_ID"
region = "global"

client = AnthropicVertex(project_id=project_id, region=region)

message = client.messages.create(
    model="claude-opus-5-6",
    max_tokens=1024,
    messages=[{"role": "user", "content": "Hey Claude!"}],
)
print(message)
```

Setting `region` to `"global"` selects the global endpoint. Because the script names Claude Opus 5.6, the project needs data sharing turned on or zero data retention approved for that model, and without one of them the request returns a 403 error.

Notice two things that the script leaves out. It builds no URL, although this offering identifies the model through the Agent Platform endpoint URL. The analyst passes `model` as an ordinary argument, and the SDK relocates the value into the URL. The script also never mentions `anthropic_version`, the field that carries the API version. The SDK supplies it, choosing the same API version that it uses when talking to the Claude API. Someone sending the request by cURL would have to deal with both details by hand.